A student building a course-scheduling agent gets replies with commentary before and after the actual proposal. He has been trimming them by hand and wants Python to do it.

His agent runs in Claude Agent SDK plan mode (`permission_mode="plan"`, where the agent plans without executing), and his prompt asks for the plan inside `<plan></plan>` XML tags. The Claude Cookbook chief of staff notebook extracts it with a regular expression:

```python
import re

def extract_plan_from_text(text):
    match = re.search(r'<plan>(.*?)</plan>', text, re.DOTALL)
    if match:
        extracted = match.group(1).strip()
        if len(extracted) > 200:
            return extracted
    return None
```

`match.group(1).strip()` gives the trimmed text between the tags. The function returns `None` if the tags are missing or the content is empty. The 200-character check also rejects trivial matches, which could otherwise count as success and produce empty plan files.